A ceramics teacher knows the mood he wants for his evening wheel-throwing class: slow, warm, a little like a rainy afternoon. He cannot name songs that fit, and he would like a set of tracks assembled from that description alone.

The Spotify plugin for Claude has a feature for this case. A listener describes a vibe, meaning a mood or atmosphere in their own words, and gets a personalized playlist made to match it. He could type, "Make me a playlist that feels like a slow, warm, rainy afternoon."

One condition matters before he tries. The plugin's listing in the Claude marketplace names this feature for Spotify Premium listeners specifically, so he should check that he is one. Asking for existing songs, artists, albums or playlists appears on the listing separately, without that Premium wording.